**Q: My MCP server only runs at a public URL, no package at all. Why did `mcp-publisher init` give me a `packages` block, and what do I do with it?**

The `init` command generates a `packages` entry even for a remote-only server, so you edit `server.json` yourself. Replace the `packages` array with a `remotes` array:

```json
"remotes": [
  {
    "type": "streamable-http",
    "url": "https://weather.example.com/mcp"
  }
]
```

A remote-only server's `server.json` must include a `remotes` entry and can omit `packages`, which lets you publish metadata to the MCP Registry (currently in preview) without any npm package. The URL has to be publicly accessible. The Registry verifies that you control the namespace in `name`, but it does not verify that you control the remote URL.